**Keeping tools available after a programmatic pause**

Two things depend on the tool definitions sent when answering a paused script in the Claude API's programmatic tool calling feature, which lets a model such as `claude-opus-5-6` invoke your tools from code. First, the script cannot resume unless the code execution tool is still declared (the feature needs this version or a later one):

```python
{"type": "code_execution_20260120", "name": "code_execution"}
```

Second, whatever definitions accompany the result determine what both the model and its script can call until the turn ends. Both needs are met by resending, unchanged, the `tools` array from the request that began the workflow.